An electronics hobbyist sees a clip of a gadget coaching someone through a stir-fry and wants to know what sensors it has. How does it tell what is in the pan, how hot things are, and what the cook just said?

The gadget is Gambit Robotics' kitchen device, and Anthropic's case study lists its parts. It is a custom hardware platform with an RGB camera (an ordinary color camera), a thermal camera, and a microphone and speaker. Claude processes these inputs to guide users through any recipe, from any source, in real time. The vision and thermal data let Claude watch the stove and adjust its guidance to what is actually happening, while the microphone and speaker carry the voice side, including recipes given by voice input.